`IZoomVideoSDKCmdChannel` is the custom signaling channel of the Zoom Video SDK for Windows, returned by the SDK object's `getCmdChannel()`. The Zoom plugin's Windows API reference gives it a limit of at most 60 messages per second. It has two methods, both returning `ZoomVideoSDKErrors`: `sendCommand(user, command)` sends a command to one user, and `sendCommandToAll(command)` broadcasts a command to all users.